A person who works with two teams in an agency cannot be placed in both teams' workspaces at the same time in Claude for Government. Those workspaces are called organizations, and the rule is at most one organization per user at any given moment. Tenant administrators decide which organization a person joins with the routing rules on the Identity and access page, and a rule can move someone out of one organization and into another.